A Claude Messages API response that says `not available for HIPAA-configured organizations` is a 400 error with two conditions behind it: the request uses async tools, and its organization has HIPAA readiness enabled. A request uses async tools if it has the wait tool, a running result, or a late result. Such an organization has no access to the feature. Turn each async call into an ordinary call with one final result, and take the wait tool out of `tools`.